When an app misbehaves on Windows, technician Ingrid usually resets or reinstalls it. A lawyer's Claude app is acting up, and she is ready to do the same.

The firm installed Claude Desktop on third-party (3P) with the MSIX installer, so she needs to back up first. With MSIX, a user's data can also be under `%LOCALAPPDATA%\Packages\Claude_pzs8sxrjxfjjc\LocalCache\`, in either of two folders:

- `Local\Claude-3p\`
- `Roaming\Claude-3p\`, for data from versions earlier than 1.5186.0

An uninstall or a reset of the MSIX package can delete the data in these folders. Ingrid should check both and copy whatever she finds before going ahead.

Data at `%LOCALAPPDATA%\Claude-3p\` behaves differently: it stays on the device after an uninstall or a reset, sign-ins included, so those actions do not clear it.